Which terms apply when a workspace on Claude Models on Google Cloud (Anthropic managed) gets its safeguards turned on? The answer is whatever agreement your organization holds with Anthropic, for example the Service Specific Terms, the Commercial Terms of Service or the Internal use only terms. Those agreements are the basis on which Anthropic makes Enterprise Frontier Safeguards available while the feature is in beta.